How many tokens does a cleaned-up web page contain, and how much did it shrink compared with the raw version? Users of the Lyrenth plugin for Claude get both answers whenever a page is read. Lyrenth strips navigation and boilerplate from a public URL to produce Markdown, and it reports the token count and the size reduction in what it calls a provenance header.